**Q: I believe Chrome DevTools MCP is an optional extra for the UI5 Modernization plugin rather than something I have to set up first. Am I right?**

You're right. The UI5 Modernization plugin, a toolkit for modernizing SAPUI5 and OpenUI5 applications, can optionally integrate Chrome DevTools MCP (MCP stands for Model Context Protocol), and the purpose of that integration is automated browser testing. The requirements that the plugin's claude.com marketplace listing states are different ones: a UI5 project with `ui5.yaml` and a clean git working directory. Chrome DevTools MCP comes into play if you want browser testing automated as part of your modernization work.